A game developer works on a Windows laptop but builds inside a Linux environment on it. Her studio connects Claude Desktop to Claude Platform on AWS, and everyone signs in as themselves through IAM Identity Center. When she opens a Code session in the Linux environment, the app won't start it.

She should check two things. Code sessions in Windows Subsystem for Linux (WSL) work with AWS sign-in, the method in which each person signs in individually, in Claude Desktop 20.10192.0 or later. An earlier version can refuse to start these sessions, so updating comes first. Next, the WSL distribution has to mount the Windows drive. It does so by default, so this matters mainly if someone changed that behavior. With the drive mounted and a current version, AWS sign-in supports her WSL Code sessions.